**Q: If I see `mcp_server_managed_auth_issuer_registered`, that proves the MCP server now trusts our identity issuer, doesn't it?**

No. Despite the name, the event's presence marks the request, not its success. The Claude Compliance API (`GET /v1/compliance/activities`) records it when an administrator asks an MCP server's authorization server to trust an identity issuer for the organization's enterprise managed authorization, also called auto-connect. It is recorded whether the server accepted the request, refused it or gave no clear answer.

A missing event doesn't prove that nobody tried, either. Most attempts that ended before Claude tried to send the request are not recorded, for example when the administrator declined at the authorization server's sign-in page. Rarely, an attempt that got further also goes unrecorded.